# Worked example: triaging a personalization feature

The `use-case-triage` skill in the privacy-legal plugin of Anthropic's claude-for-legal repository uses this sample request:

```
/privacy-legal:use-case-triage "New feature that uses behavioral data to personalize content recommendations"
```

The skill decides whether an activity needs a privacy impact assessment (PIA), and its Step 1 says to ask before classifying when a description is vague. This one names a purpose but leaves much open. Which categories of behavioral data are processed? Are the data subjects customers, employees or third parties? Is the data newly collected or repurposed? Is a vendor involved, new or existing? Does an automated decision affect anyone? Will the feature be internal only, customer-facing or public?

The answers feed Step 3's check of US federal sectoral regimes. The request does not say whether any applies, so each is tested against the facts. By the skill's description, COPPA reaches data from children under 13 when collected by an operator of an online service directed to children or with actual knowledge; it brings parental consent, notice, deletion rights and strict limits on retention and sharing. FERPA reaches education records held by a school or by a service provider acting for one, with consent requirements for disclosure and directory-information carve-outs. Video-viewing records point to VPPA, carrier data to CPNI, DMV records to DPPA, and SMS/call consent to TCPA.

The same answers are compared with the skill's strong indicators: new or novel use of technology, children's data, datasets combined that were not collected together, data that could enable discrimination, processing users would not expect, and tracking-based ad-tech such as lookalike audiences or cross-context behavioral advertising. If one or more is present and research finds no mandatory trigger, the feature is classified PIA REQUIRED, short of DPIA MANDATORY (a regime-mandated data protection impact assessment), with a flag in the output.